The PlaceCall plugin, which is listed in the Claude marketplace and makes phone calls to US businesses with an AI caller, provides five tools. Its listing names them as follows:

- `answer_question`
- `get_call_result`
- `place_call`
- `prepare_call`
- `suggest_places`

With these tools available, the plugin places calls on the user's behalf, and the user confirms each call.